**Can Claude Sonnet 5.5 stay as the advisor when I upgrade the main model?**

*I like to change one thing at a time, so my plan was to move requests to Claude Sonnet 5.6 and leave my advisor on 5.5 for now. Fine?*

That pairing fails. With the advisor tool, which is in beta, a Claude Sonnet 5.6 request returns a 400 error when the advisor is Claude Sonnet 5.5. The tool accepts fewer advisors with the newer model, so the advisor has to change along with it. Switch to a supported advisor; Claude Sonnet 5.6 itself is one. If the switch changes the tools in your request, make it in new conversations rather than ongoing ones.